Claude Cowork can reach desktop apps when computer use is enabled. Computer use is what lets Cowork open and operate native applications on the user's machine. With it, Cowork can edit a PowerPoint, fill a form in a desktop tool, or click through software that has no API. Operating desktop applications in this way is outside what Claude Chat can do.